**The Zoom plugin's AI-powered Team Chat bot: an overview**

Anthropic's `knowledge-work-plugins` GitHub repository contains a Zoom plugin under `partner-built/zoom-plugin`, a Claude plugin for planning, building and debugging Zoom integrations. One of its use cases, titled "AI-Powered Team Chat Bot with LLM Integration", describes a bot for Zoom Team Chat that relies on a large language model (LLM), either Claude or GPT, to understand natural language. The bot is designed so that it can be chained with the plugin's other Zoom skills.

The use case sets four aims for the bot. It should respond to natural language queries, be able to trigger the creation of a Zoom Meeting, be able to search and retrieve chat history, and provide intelligent assistance across Zoom products.

Four skills from the plugin are listed for the work. The primary one is `zoom-team-chat`, which covers chatbot functionality. Meeting creation and user management come from `zoom-rest-api`. The other two are marked optional: `oauth` for user authentication flows and `zoom-meeting-sdk` for advanced meeting integrations.

The architecture is a short pipeline with a fork at the end. A user sends a message, and the Team Chat bot receives it as a webhook, an HTTP notification delivered to the bot. The bot calls the LLM and then parses the model's response for intent, meaning the action that the user wants. Three branches follow. The bot can create a meeting through Zoom's REST API, get user information through the REST API, or send a response in Team Chat. In this arrangement the LLM interprets the message, and the bot's own code makes the calls to Zoom.